**How does claude.ai Security posture decide whether `sso_enabled` passes? I assume it's always computed straight from our configuration.**

That holds only when no attestation is in effect. `sso_enabled` is an automatic control, meaning Security posture checks its current value (`current_value`) against the recommended value (`desired_state`) and takes the result from that comparison.

An attestation, which is a person's recorded statement about how the organization stands on the control, is the exception. While one is in effect, the check no longer decides the result by itself. For instance, an Accepted risk attestation makes an automatic control count as Passed even though the control isn't in place. With no attestation in effect, the result of an automatic control simply follows its check.